Two problems surface at once for a wind-farm maintenance contractor. Claude's calls to the work-order server are failing because the company's own signing credential was revoked, and there is also a token that nobody can explain. The engineer wants to fix the outage first.

In a Claude Enterprise MCP tunnel check, the Owner compares the engineer's list of certificate authorities (CAs) with **Certificates** on the tunnel's page, checks each token, and follows only the first case that applies:

1. **A certificate or token is unknown** (no cluster or host uses it, and no Owner recognizes it): respond to a compromised MCP tunnel.
2. **Your CA was revoked:** calls fail until the CA is replaced.

Both are true for the contractor, so the first case wins. The team skips the revoked-CA steps and responds to a compromise.